**Q: A survey card showed up while I was using Claude at work. That's Anthropic collecting product feedback, isn't it?**

No, it comes from your own organization. The card carries your organization's name and states that answers are sent to your organization's admins, not to Anthropic. Admins use these surveys to ask how people are working with Claude. Surveys count as the organization's data, so Anthropic accesses them only as necessary to operate the service. The feature is in beta for Claude Enterprise plans and can't be used during the beta by organizations with customer-managed encryption keys (CMEK). If your organization is a regulated customer, including a HIPAA customer, keep regulated data such as PHI out of your answers.